**Hermoso Social Scheduler: what it does and where it posts**

Hermoso Social Scheduler is a plugin listed in the Claude marketplace. Its listing describes a tool for publishing and scheduling a user's own posts to that user's own connected accounts, meaning accounts that belong to the user and have been connected for use with the plugin. The listing names two further functions alongside publishing and scheduling: the user can see what is queued, and can see which posts performed.

The destinations fall into two groups. The first is a set of ten social and video networks: Facebook, Instagram, Threads, X, LinkedIn, Pinterest, Bluesky, Telegram, YouTube and TikTok. The plugin can publish a post to a connected account on any of these or schedule one there.

The second group has eight more destinations, and the listing attaches the words "where connected" to them. They are Google Business Profile, WordPress, Webflow, Wix, a Shopify blog, Slack, Discord and Whop. For Shopify, the named destination is the blog specifically.

Counted together, the listing names eighteen destinations. The word "own" appears twice in its opening description, once for the posts and once for the accounts, so the stated scope of Hermoso Social Scheduler is the user's content going to the user's connected accounts.